“No Claude usage found in Microsoft Foundry for this subscription” can appear in Claude Platform's Verification Portal after an Azure subscription is verified but not linked. Confirm that this subscription is one where you use Claude. With no Claude model deployed in it, deploy a model and link again; if one is deployed, contact your account team. These steps don't apply when your own customers use Claude through your product, in which case you contact the account team without relinking.